**Several environments on one GKE cluster need several checks**

When more than one environment of self-hosted Claude Managed Agents has the sandbox chart installed, a single lookup does not settle whether a migration from Agent Sandbox `v1alpha1` to `v1beta1` is due on Google Kubernetes Engine (GKE). Each install is examined under its own Helm release and namespace:

```bash
helm get manifest <release> --namespace <namespace>
```

For a release named `cma` in the namespace `cma`, that is `helm get manifest cma --namespace cma`. In the output, the value to read is the API version of the `SandboxTemplate` object.